Eli's startup hosts one agent service for many customer companies. In testing, he notices a session for one customer following notes written for another.

He needs multi-tenant isolation, where each tenant is one customer. In the Claude Agent SDK, three options isolate a tenant's settings and memory:

- `settingSources` (TypeScript) / `setting_sources` (Python) picks which settings files and CLAUDE.md files load; `[]` skips user, project and local sources.
- `env` sets environment variables for the Claude Code process running the session.
- `cwd` sets the working directory, which determines project settings and hooks, skill discovery and session storage.

```python
options = ClaudeAgentOptions(
    setting_sources=[],
    env={"ANTHROPIC_BASE_URL": "https://gateway.example.com"},
    cwd="/path/to/repo",
)
```

Eli fills in per-tenant values. Python merges `env` over the inherited environment, whereas TypeScript replaces it, so there he spreads `process.env` to keep variables such as `PATH`.